Patrons of a public library chat with a book-recommendation bot built on Claude Haiku 4.5 through the Messages API. Avid readers keep one conversation open for months, so the developer wants old turns summarized automatically while staying on a Haiku model.

Threshold compaction does this, in beta, but Claude Haiku 4.5 is not listed for it on the Messages API. There, the only Haiku model listed is Claude Haiku 5.5. Haiku 4.5 is listed for compaction only under Managed Agents, on the Claude API, Claude Platform on AWS, and Claude Models on Google Cloud (Anthropic managed). To keep the Messages API, change the model, as in this Python call:

```python
client = anthropic.Anthropic()

response = client.beta.messages.create(
    betas=["compact-2026-01-12"],
    model="claude-haiku-5-5",
    max_tokens=16000,
    messages=messages,
    context_management={"edits": [{"type": "compact_20260112"}]},
)
```